Mei freelances for a yoga studio that wants students to test their speakers, microphone and camera on its website. She wonders whether she must ask the owner for developer keys before she can begin.

According to the Probe SDK runbook in the partner-built Zoom plugin, part of Anthropic's knowledge-work-plugins repository, she does not. Core diagnostics with the Zoom Probe SDK, Zoom's web diagnostics kit, require no Zoom Marketplace credentials.

A different input is required. Explicit audio input/output and camera diagnostics need device IDs, the identifiers of the particular microphone, speaker or camera under test. The runbook's lifecycle puts the device steps ahead of the media tests: `requestMediaDevicePermission()` comes first, `requestMediaDevices()` second, and `diagnoseAudio(...)` or `diagnoseVideo(...)` third. Mei can skip the credentials request and concentrate on having those IDs ready.